**`beta.models.list` in four SDK languages**

`list` on the beta Models namespace returns a page of Claude models and accepts `betas`, a list of beta names to send as headers. This is the form to use with SDKs for API version `2026-10-21`, where the non-beta `list` has dropped that argument.

```python
page = client.beta.models.list(betas=[beta])
```

```typescript
const page = await client.beta.models.list({ betas: [beta] });
```

```ruby
page = client.beta.models.list(betas: [beta])
```

```php
$page = $client->beta->models->list(betas: [$beta]);
```